Developers starting a team of agents in Claude Managed Agents (beta) may look for a place to list the subagents when the session begins. Nothing of the kind is required, because the team's membership is stored on the coordinator, the agent that does the delegating, and is read from its configuration. The list is written in the `multiagent` field of `agents.create()` or `agents.update()`. After that, passing the coordinator's ID as `agent` to `sessions.create()` is enough for the roster to be resolved.